Twenty Connector Request Blocks is the default page size when a Claude Enterprise organization lists them through the beta Connectors API. To get anywhere from 1 to 1000 per page, the caller of List Connector Request Blocks sets the `limit` query parameter. To fetch the following page, the caller takes the response's `next_page` token (a string, or null) and sends it unchanged as the `page` query parameter, since the cursor is opaque.